**How to shape a report with the Usage and Cost Analytics API (beta)**

Anthropic's Usage and Cost Analytics API reports token usage and cost, and it is in beta. Building a report with it involves one required header, two choices about how the results are cut, and an allowance for data freshness.

1. **Send the header.** Each request needs `analytics-usage-cost-2026-08-24`.

2. **Pick what to filter or group by.** Filtering narrows the results, and grouping breaks them out into separate totals. The available dimensions are model, workspace, API key, and the user or service account behind each request. API key works only for Claude Console organizations, so a Claude Enterprise report has to use one of the others.

3. **Pick a time bucket.** A bucket is the span of time that each slice of the results covers. The choices are a day, an hour, or a minute.

4. **Allow for refresh time.** Data usually refreshes within 4 hours, although it can take as long as 24 hours. Figures for very recent activity may not have arrived when you query them.

As an example, a Claude Console administrator who wants to see which key drove spending last week could group by API key and use daily buckets. An administrator on Claude Enterprise asking a similar question could group by the user or service account behind each request instead.